Teams whose tokens come from somewhere other than AWS, Google Cloud, or Kubernetes can still use signed JWTs for signing in with Claude (beta). The condition is an OpenID Connect (OIDC) provider that allows you to set the JWT's audience; such a provider can act as a federation issuer. Add it through Workload Identity Federation, or with **Register a new issuer** followed by **Register**. On the app's **Client authentication** tab, the issuer that signs the back end's tokens is selected as the **Identity provider**.